**Q: I've been asked to document exactly which Claude Code processes go through our mandatory launcher once `CLAUDE_CODE_PROCESS_WRAPPER` is set. What's on the list?**

With the variable pointing at your launcher (Claude Code v2.1.208 or later, on platforms other than Windows), these processes start through it:

- The background service that `claude agents` and background sessions start on demand.
- The terminal host and the Claude Code session inside every agent view row, including the warm standby sessions the service keeps ready.
- Sessions the service respawns after an update or a crash.
- The relaunch Claude Code performs of itself to finish installing an update, including agent view's restart-for-update action.

From v2.1.210, Remote Control session processes and agent team split-pane teammates are covered as well. A session that a user starts in a terminal isn't on the list.